A developer at a logistics firm has an agent that traces missing shipments over an hour or more. Partway through, it loses track of findings it made early on, and it stalls whenever none of its narrow tools fits the problem.

Anthropic's July 22, 2026 article on Outtake's Recon Agent speaks to both problems. The Recon Agent is an autonomous cyber investigator built with Claude Code and the Claude Agent SDK. Outtake's takeaway was that a filesystem enables memory that survives compaction, the condensing of a long session's earlier context. Agents are typically given very specific, nuanced tools. Giving one a filesystem together with the ability to write, read and run code helps it respond to obstacles. The article's heading for this lesson is "a filesystem and bash is all you need." For the logistics developer, that means adding file storage and code execution to the agent's toolset.